# Decision guide: four specialized tools in the TypeScript Agent SDK

Match the need to the built-in tool, then check its condition. MCP servers are external servers that offer tools and resources to a session through the MCP standard.

| Need | Tool name | Input |
|---|---|---|
| Work with docs in the attached claude.ai Project | `Projects` | `method` (required) |
| See what a directory resource on an MCP server contains | `ReadMcpResourceDirTool` | `server`, `uri` |
| Pick up changes to MCP servers' tool lists | `RefreshMcpTools` | optional `server` |
| Ask a new Cowork user for their role | `ShowOnboardingRolePicker` | none |

**Choose `Projects`** for Project content. Its methods are `project_info` (metadata plus doc list), `project_read` (one doc by `path`), `project_search` (knowledge base query), `project_write` (create or replace a doc) and `project_delete` (remove a doc by `path`).

**Choose `ReadMcpResourceDirTool`** for one level of a directory: it returns direct children and never recurses. The server must have declared support for directory listing. Some sessions have directory listing off, in which case `resources` comes back empty and `error` says that directory listing isn't enabled.

**Choose `RefreshMcpTools`** to query connected servers for their tools again and apply the differences. Naming a `server` restricts the refresh to it; leaving it out refreshes every connected server. The tool needs Claude Code v2.1.211 or later, `CLAUDE_CODE_ENABLE_REFRESH_MCP_TOOLS=1` in the SDK's `env` option, and at least one MCP server in the session.

**`ShowOnboardingRolePicker`** belongs to Cowork onboarding. It displays a row of clickable role chips so that the user can pick a role and get a matching plugin installed. The client defines the roles, and the call blocks until the user answers.